Untested cells can remain on the grid when an eval-driven search over Claude model tiers and effort levels finishes. What matters is that none of them is projected to cost less than the incumbent, the passing cell whose cost c* is the figure to beat, and that the extension trigger is not asking for a probe of the above-grid tier at low effort. The walk's stop rule applies at that moment, and the team takes the incumbent as its result.